# Is the one-line edit the whole job?

Mei leads quality assurance for a language-tutoring startup. A developer has swapped the model name in the code and marked the ticket done. Before signing off, she wants to know whether anything else needs checking.

More remains. The ticket concerns Claude Opus 4.5, which Anthropic deprecated on November 23, 2026. On the Claude API, the swap is from `claude-opus-4-5-20251101` to `claude-opus-5-5`, but Anthropic's deprecation notice adds that the migration guide lists the other changes to test before retirement.

Mei reopens the ticket, works through the changes in the migration guide, and schedules the testing ahead of the retirement date. For her team, which uses the Claude API, that date is January 22, 2027. Finishing earlier matters because requests to Opus 4.5 fail on a platform once the model has retired there.